# Troubleshooting Requests to Claude Sonnet 5

**Symptom: the request fails with a 400 error.**
Look for `temperature`, `top_p`, or `top_k` in the request. Setting any one of them on Claude Sonnet 5 produces a 400. Delete the parameter and resend.

**Symptom: you are unsure the model string suits your platform.**
The ID `claude-sonnet-5` is correct for the Claude API, Microsoft Foundry, Claude Platform on AWS, and Claude Models on Google Cloud in both its Google managed and Anthropic managed forms. Amazon Bedrock uses `anthropic.claude-sonnet-5`, while Amazon Bedrock (bedrock-runtime) uses `global.anthropic.claude-sonnet-5`.

**Symptom: the task needs more than 128K output tokens.**
That number is the ceiling of the synchronous Messages API for Claude Sonnet 5. A higher limit exists in beta on the Message Batches API: with the beta header `output-300k-2026-03-24`, the model supports up to 300k output tokens.

**Symptom: the model thinks although the request never asked it to.**
This is expected. Claude Sonnet 5 has adaptive thinking switched on by default, which means the model itself decides how much to think. Adjust the depth through the `effort` parameter, whose default for this model is `high` on the Claude API and in Claude Code. The `budget_tokens` setting belongs to extended thinking, the manual mode found on earlier models.

**Symptom: you want to confirm a limit from a program.**
Query the Models API, which reports limits and capabilities programmatically.